**Date filtering in build-dashboard: how does it work, and what happens if I fill in only one date?**

An empty bound is simply ignored. The build-dashboard skill (data plugin, Anthropic's anthropics/knowledge-work-plugins repository) uses two `<input type="date">` fields with the ids `filter-date-start` and `filter-date-end`, and each calls `dashboard.applyFilters()` on change. Its helper turns values into dates with `new Date()` and removes rows earlier than the start or later than the end:

```javascript
function filterByDateRange(data, dateField, startDate, endDate) {
    return data.filter(row => {
        const rowDate = new Date(row[dateField]);
        if (startDate && rowDate < new Date(startDate)) return false;
        if (endDate && rowDate > new Date(endDate)) return false;
        return true;
    });
}
```

Since the comparisons are strict, a row whose value equals the start or end date's value is kept.